**Q: A vendor gave us a URL for their MCP server and said "point Claude at it." What does that mean in practice, and who opens the connection?**

They most likely mean the MCP connector, a beta feature of the Claude Messages API. With it, Claude calls tools hosted on a remote MCP server directly as part of a Messages API request. Anthropic makes the MCP connection on the server side, so your application does not have to open it.

Your part is the request itself. Call `client.beta.messages.create(...)` with the beta flag `mcp-client-2025-11-20`, put the vendor's URL and a name for the server in `mcp_servers`, and add an `mcp_toolset` entry to `tools` that refers to the server by that name. Both parameters are required together.